A list of settings to change is what a developer receives after checking a Claude Managed Agents agent against Anthropic's published security guide from within Claude Code. That list arrives as a report in the terminal, and it comes from running one slash command:

```
/claude-api managed-agents-secure
```

Anthropic's changelog illustrates the feature with a Claude Code terminal showing this command and its report.